State, list, text and day are the four ways in which Claude can search through a user's tasks, and Claude can also read any one task completely, its note included. Both the searching and the full reading depend on having Taskaid connected. Taskaid is a personal workspace for tasks and day plans that the Claude marketplace lists and that every assistant a user connects can share.